**Claude as a debate or brainstorming partner**

Claude, from Anthropic, can act as a partner for debate or brainstorming. A person can bounce ideas off Claude, have it help generate different viewpoints on a question, and ask it for recommendations. Claude is also great for general conversation, so the exchange doesn't have to be a formal debate.